**How per-token prices fall when upgrading from Claude Mythos 5.1**

Three prices drop in this migration, each quoted in USD per million tokens. Input goes from $10 to $8, output goes from $50 to $40, and reads from the prompt cache go from $0.25 to $0.20. In each pair, the higher number is for Claude Mythos 5.1 and the lower number is for Claude Mythos 5.2 (`claude-mythos-5-2`). The cache read price is set per model, and $0.20 is the Claude Mythos 5.2 figure.